**Checking that a Claude Code install succeeded**

A line like `2.1.211 (Claude Code)` in the terminal is the sign that Claude Code installed correctly. A response of `command not found` or `not recognized` means the next step is to verify your PATH. To see which result you get, open a new terminal window once the installation has finished and run `claude --version` there.